"No changes recommended" is a valid result of a Claude API cost-optimization pass (`/claude-api cost-optimize`). It applies when none of the candidate levers, the individual techniques for cutting spend, clears the ranking floor that a lever must pass to be recommended. The workflow counts this as a successful outcome. The report states it plainly in place of the changes deliverable and does not manufacture a lever to fill the space.